A freelance developer named Tomás is building an internal dashboard for a publishing house. One panel should show each cap on the company's Claude usage as a row with a label and a number, and he needs to know what shape a single cap takes so he can define his data model.

In the Claude API's beta organization reference, that shape is the object `BetaOrganizationRateLimitValue`. It has two fields:

```
BetaOrganizationRateLimitValue object
  type: string
  value: number
```

The `type` field is a string that names the limiter type, meaning which kind of limit this is. The `value` field is a number that gives the configured limit value for that limiter type. For Tomás, `type` supplies the label column and `value` supplies the number column. He should read the two together, since the number applies to the limiter type named beside it.